Offline access is what an app requests when one ID token at login isn't enough. In signing in with Claude (beta), the app receives a signed ID token with the user's approved details once the user approves the sign-in. By asking for offline access, the app can get new ID tokens later. One use for them is checking that the user's access hasn't ended.